Kenji is a game developer who wants direct messages to his Discord bot to land in Claude Code on his laptop. He assumes he must set up a tunnel or open a port on his home router so Discord can call his machine.

With a Claude Code channel for a chat platform, that work is unnecessary. A channel is an MCP server that pushes events into a session. For Telegram and Discord, the channel plugin runs locally and polls the platform's API, asking it for new messages. When someone DMs the bot, the plugin picks up the message and forwards it to Claude. Because the plugin fetches messages itself, Kenji has no URL to expose.

Discord is one of the channels included in the research preview. Team and Enterprise organizations must explicitly enable channels first.